Every app that signs people in with Claude, a beta feature, gets a pairwise `sub` in its ID tokens, and every app uses just one ID token signing algorithm. The discovery document advertises more than that. It shows `public` alongside `pairwise` under `subject_types_supported`, and it shows both `ES256` and `RS256` under `id_token_signing_alg_values_supported`.